Scientific-problem-selection, a nine-skill framework in Anthropic's Bio-Research plugin, gives postdocs and principal investigators different guidance. Postdocs use all nine skills, with emphasis on independence and risk management, over 1-2 weeks of intensive planning when starting a new position, planning independent projects or applying for fellowships. Principal investigators focus on Skills 1, 3, 4 and 6 (ideation, impact, parameters, adversity) for a new lab, a new direction, mentoring trainees or grant cycles, on an ongoing basis integrated into lab culture.